A workload authorization grant credential, written `wag`, sits beside `mcp_oauth` and `static_bearer` in the MCP category of Claude Managed Agents (beta) vault credentials. It differs in two ways. The developer stores no token in it, and the agent calls the OAuth-protected MCP server under its own identity instead of as a user. Like the other MCP types, it is keyed by `mcp_server_url`.